**Q: Our design stuff is spread over half a dozen places. What can Bolt's design system agent read, and what does it do with it all?**

Bolt's design system agent, which StackBlitz built on the Claude Agent SDK, takes in Storybook sites, GitHub repositories, npm packages, Figma tokens and documentation files. You point the agent at all of your sources, and it makes a thorough pass across each one. Along the way it resolves conflicts, maps design tokens and works out component variants. What comes out is a consolidated intermediate representation of the full design system, which brings those scattered materials together into one unified system that Bolt can then use when it builds prototypes.